**VectorIndex and BM25Index: a shared API**

`VectorIndex` and `BM25Index` are the two Python search classes in the retrieval-augmented generation (RAG) pipeline of Claude Academy's Building with the Claude API course. `VectorIndex` performs semantic search with vector embeddings, and `BM25Index` performs lexical search with BM25. Their APIs are nearly identical: each has an `add_document()` method and a `search()` method. That consistency makes it straightforward to wrap both in one class, `Retriever`, and to combine them without tight coupling.